**Permission levels in a shared Claude project**

Shared projects, available on Claude for Work (Team and Enterprise) plans, have three permission levels.

1. **Can view:** members see project contents, access knowledge and chat, but can't make changes. It is read-only access with discussion rights.
2. **Can edit:** members can modify instructions, update knowledge, manage other members and actively contribute.
3. **Owner:** the project's creator controls everything, including who sees the project, and can share it with specific people or make it visible to the entire organization.